An engineer and an Owner each handle one part of disposing of a Claude Enterprise MCP tunnel's setup token, the credential whose holder can add or revoke the tunnel's certificate authorities. The engineer acts first, on the Kubernetes side, if a token was stored for the install:

```bash
kubectl -n mcp-tunnel delete secret tunnel-setup
```

Stopping there leaves the token valid, since removing a Secret has no effect on revocation. The Owner completes the job in claude.ai by opening the tunnel's page and revoking it under **Setup tokens**.